SEP-2164, the Model Context Protocol (MCP) proposal created on 2026-01-28, argued against giving resource not found its own protocol-defined custom error code. A custom code would have required every client to be updated before it could recognize the value. By contrast, `-32602` (Invalid Params) already carries the correct meaning and is universally understood by JSON-RPC libraries, so the proposal adopted it for resources that do not exist.